**Decision guide: a running conversation needs an edit while moving to Claude Opus 5.6**

Some live Messages API conversations already contain an edit, or need one as part of the migration, such as a changed tool definition. Claude Opus 5.6 applies a prefix check to each returned thinking block, requiring the `system` prompt, `tools` and earlier messages to be unchanged. Two questions settle what to do.

**Can the edit fail the check?**

- If the conversation started on Claude Opus 5.5, Claude Sonnet 5.5 or Claude Sonnet 5.6, it can, because the check also covers thinking blocks produced before the switch.
- If it started on Claude Opus 5, 4.8, 4.7, 4.6, 4.5, 4.1 or Claude Sonnet 5, the edit can fail only when the conversation already holds blocks from a model with preserved thinking, such as Claude Opus 5.6.

**If it would fail, which route do you take?**

- *Stay put.* Finish the conversation on the current model, without the migration changes.
- *Drop the blocks.* Have the API discard the thinking blocks that fail.

For the second route, modify every remaining request in that conversation. Each one carries this header:

```text
anthropic-beta: thinking-binding-controls-2026-08-01
```

Each one also sets `block_binding` inside `thinking`, beside a `display` setting if you have one:

```json
{
  "thinking": {
    "type": "adaptive",
    "block_binding": { "prefix_mismatch_behavior": "drop_block" }
  }
}
```

Such a request succeeds, but the reasoning in the dropped blocks is left out. Dropping blocks can also raise output tokens, which is why `"drop_block"` is a stopgap rather than a permanent setting.